**Q: Our team picks models by leaderboard score, and I'm curious how others do it. My impression is that Cognition, the company behind Devin, puts its engineers' judgment above benchmarks. True?**

That's correct. Cognition has watched models ace a benchmark and then fall apart the moment its engineers tried to use them. "We've been burned like this a bunch of times," said Silas Alberti, the company's SVP of Research. As a result, the team trusts its own engineers over any score. Its highest-taste developers put each new model through a real day of work, and the bar is whether the resulting code is something they would actually keep. Alberti sums up the attitude as "we trust no eval," where an eval is a scored test of a model.